The Brand24 app, according to its Claude marketplace listing, makes Claude "more than just an AI assistant". The listing claims that with the app Claude becomes a source of real-time intelligence in three areas: brand, market and competitors. That intelligence is described as powered by the user's Brand24 projects. This is the listing's own characterization of the app.